A working directory or environment variable set in a developer's local shell does not carry over to Anthropic's sandboxed container, and the container's state does not carry back. An application meets this separation when it gives Claude both kinds of execution through the Claude API. The container belongs to the code execution tool and the local session to the bash tool, and the two environments keep their state apart.